**Is Claude's thread feature ruled out for only ZDR, or HIPAA too?**
*A conference talk mentioned that message threads miss zero data retention. I took that to mean HIPAA was covered, since the speaker never brought it up.*

Both are ruled out. On Claude Platform, message threads (the beta feature that stores a Messages API conversation server-side between turns) have the status "Not eligible" for zero data retention (ZDR) and "Not eligible" for HIPAA. The HIPAA side also shows up at request time: threads don't support organizations that have HIPAA readiness enabled. Such a request can be rejected with a 400 error and the code `thread_unsupported_request`, and `error.details.unsupported`, when present, can hold `hipaa`. The remedy there is to send the full conversation without `thread`.